**`good first issue` and `help wanted` (MCP SDK status labels)**

`good first issue` and `help wanted` are two of the five status labels used in Model Context Protocol (MCP) SDK repositories, and they address different audiences. `good first issue` marks an issue that is good for newcomers. `help wanted` marks an issue where contributions are welcome from people who are familiar with the codebase. Since an issue gets one status label, maintainers choose between them, using these exact names in every repository.